# Troubleshooting: a Claude API PDF citation points only to a page

**Symptom.** You send a PDF document block with `"citations": {"enabled": True}` to the Claude API and want to show users the exact passage, but the citation locates it only by page.

**Cause.** This is a known limitation. PDF citations have the type `page_location`, and page numbers are the only location they return. Plain text documents behave differently: their citations have the type `char_location` and come with `cited_text`, the passage quoted from the document, and `document_title`, the title you set on the block.

**Fix.** Match the returned cited text against the page contents with a third-party library. The Claude Cookbook citations notebook, which uses Python and `claude-sonnet-5-5`, does this with PyMuPDF (installed as `pymupdf`, imported as `fitz`) and saves a new annotated PDF. Here `response` is the result of `client.messages.create`, `pdf_path` is the PDF you sent, and `output_pdf_path` is where the copy goes.

```python
import fitz  # PyMuPDF

doc = fitz.open(pdf_path)
for content in response.content:
    if hasattr(content, "citations") and content.citations:
        for citation in content.citations:
            if citation.type == "page_location":
                text_to_find = citation.cited_text.replace("\u0002", "")
                start_page = citation.start_page_number - 1
                end_page = citation.end_page_number - 2
                for page_num in range(start_page, end_page + 1):
                    page = doc[page_num]
                    for inst in page.search_for(text_to_find.strip()):
                        highlight = page.add_highlight_annot(inst)
                        highlight.set_colors({"stroke": (1, 1, 0)})
                        highlight.update()
doc.save(output_pdf_path)
doc.close()
```

**Search the right field.** Look for `cited_text`, not the block's `text`. The `text` is Claude's own phrasing of the claim, while `cited_text` is the original passage. In the notebook's plain text example with `claude-sonnet-5-5`, the answer read "Points have an expiration period of 12 months from the date they are earned." and the quoted passage read "Points expire 12 months after they are earned."